Each identity token that reaches a Claude Tag gateway holds one exact address in its `aud` claim, such as `https://gateway.example.com`. The address has a strict form: the `https://` scheme, a lowercase host name and the standard port, without any path, query string or trailing slash. Because it is simply the gateway's public address, the operator chooses it up front. This is the gateway's audience value, and `anthropics/claude-tag-wif-gateway-sample` reads it from the `audience` entry of `config.yaml`.